List Slack Channels (GET `/v1/organizations/claude_tag/slack_channels`), the beta Claude API endpoint that lists the channels set up for Claude Tag in one Slack workspace, has a specific rule for Slack Enterprise Grid. When the organization owns a workspace only through a Slack Enterprise Grid, the request returns 404 until that workspace is set up.